**The same warning on Monday and in March**

Kwame supports a pharmacy-shift scheduling app. His notes say that an access warning goes away after a short pause, which worked on the day he first connected the company's cloud account. Months later the identical words appear when he rechecks that connection, and he wonders whether the note still applies.

The message is "Couldn't verify access" in the Verification Portal, where Claude Platform's linked cloud accounts are managed, and its remedy depends on the moment. During linking, the cloud may still be applying the setup, so the fix is to wait a minute and click **Try again**. On a refresh of an account that is already linked, the fix is to grant the access again. Kwame is in the second case, and his account stays linked while he does that.